# Code review: formatting a relayed permission prompt for a Claude Code channel

This TypeScript formatter belongs to a two-way Claude Code channel (channels are in research preview) that forwards tool-approval prompts to a chat app. It receives the `params` of a permission request.

```ts
function formatPrompt(params) {
  return `Claude wants ${params.tool_name}: ${params.description}\nReply yes or no.`
}
```

**The ID is missing.** Claude Code takes a verdict only when it carries a `request_id` it issued, and the local terminal dialog doesn't display that ID. Without the five letters (lowercase, `a`-`z` minus `l`) in this message, the remote user has nothing to echo.

**`description` alone can say nothing.** It summarizes the call in human-readable form and is never the command itself. For a Bash call where the model supplied no description, it is the constant `Run shell command`, with zero detail about what will run. A multi-line chat message has room, so it should render `input_preview`: the tool's arguments as JSON-shaped display text, keyed per top-level field. For Bash that is the command; for Write, the file path and the content. Leaving it out is acceptable when only one line fits, and the choice rests with the server.

```ts
function formatPrompt(params) {
  return `Claude wants ${params.tool_name}: ${params.description}\n` +
    `${params.input_preview}\n` +
    `Reply "yes ${params.request_id}" or "no ${params.request_id}"`
}
```

**Avoid logic that depends on preview keys.** Claude Code v2.1.234 or later masks credentials in key names inside `input_preview` as well as in values, so a displayed key may differ from the real one. A mask never covers shell syntax, path characters, or URL characters, so the command, file path, or destination stays visible.

**Handle both text fields as untrusted** unless you control the client fleet. Masking leaves the recipients unchanged: unmasked content reaches only servers opted in with `--channels` or the development flag.